Hana is building a Claude Code plugin that asks its users for a few settings, such as which staging environment to target. She restarts Claude Code again and again with `--plugin-dir` pointed at her folder, waiting for the settings form to pop up. It never does, and she begins to suspect that her manifest is broken.

The missing form has a known explanation. The dialog for a plugin's `userConfig` options doesn't open when the plugin is loaded with `--plugin-dir`, the flag that loads a plugin for one session, or when it is installed by running `claude plugin install` in the shell.

Hana can open it by hand. With the plugin loaded, she runs `/plugin configure <plugin-name>` inside the Claude Code session. For a plugin named `my-plugin`, that is:

```
/plugin configure my-plugin
```